**Changing one field without editing the body**

To rename an agent for a single run while keeping the rest of a saved definition, add a flag next to the redirect:

```sh
ant beta:agents create --name "My Agent" < agent.yaml
```

The `ant` CLI merges the two inputs, and `--name` overrides a top-level `name` in the file. Arrays are overridden too, but wholesale: one `--tool` discards the body's `tools` list rather than extending it. Objects are the exception to avoid. If `model` appears on both sides of this beta Claude API command, which value is used can vary with the `ant` version, so give it only once.